**Which field on a Claude Models API object is the context window, and which is the output cap?**

`max_input_tokens` is the context window, and `max_tokens` is the maximum number of tokens that the model can output. Both are integers. The shorter name can mislead, since `max_tokens` sounds like an overall limit but describes output. Claude Opus 4.8 shows the difference clearly: its context window is 1000000 tokens and its output maximum is 128000. In the Python SDK, with `client` as your API client:

```python
m = client.models.retrieve("claude-opus-4-8")
context_window = m.max_input_tokens   # 1000000
output_cap = m.max_tokens             # 128000
```